A billing or credentials problem in the middle of a workflow run doesn't automatically bring the run down in Claude Managed Agents (beta). The same holds for a failure of the model or an MCP server. A workflow is an agent-written program that runs other agents in session threads, and two things together end a run over such a failure: one of the run's threads fails because of it, and the workflow lets that end the run. The result is then an error of type `program_error`. The failure itself is reported on the failing thread's stream as `session.error`.